**Q: Microsoft Foundry, fetch a Claude skill by ID. Is it `Authorization: Bearer` like everywhere else?**

The Foundry request authenticates with an `api-key` header instead. Here is the Get Skill call:

```bash
curl https://$ANTHROPIC_FOUNDRY_RESOURCE.services.ai.azure.com/anthropic/v1/skills/$SKILL_ID \
    -H 'anthropic-version: 2026-10-21' \
    -H "api-key: $ANTHROPIC_FOUNDRY_API_KEY"
```

Your Foundry resource name, held in `ANTHROPIC_FOUNDRY_RESOURCE`, forms the first part of the hostname under `services.ai.azure.com`. The path starts with `/anthropic` before `/v1/skills/$SKILL_ID`. The key from `ANTHROPIC_FOUNDRY_API_KEY` is the plain value of the `api-key` header, without a `Bearer` prefix.